Anthropic's clinical-trial-protocol skill (anthropics/healthcare on GitHub) sets citation formats for protocol Section 11, References. Similar clinical trials that informed the protocol design are listed with authors, title, journal, year, volume, pages and their ClinicalTrials.gov NCT identifier:

```
[Authors]. [Title]. [Journal]. [Year];[Vol]:[Pages]. ClinicalTrials.gov Identifier: NCT[number].
```

Background literature, meaning key publications on the disease, the intervention mechanism and prior studies, uses a standard citation format in AMA or Vancouver style.